**One request with search, a custom tool and a stronger reviewer**

To give a Claude model web search, a shell command of your own and access to a stronger model's guidance, declare all three in the same Messages API `tools` array. The custom tool is defined by `name`, `description` and `input_schema`, while the other two entries carry a `type`. In Python:

```python
tools = [
    {"type": "web_search_20250305", "name": "web_search", "max_uses": 5},
    {"type": "advisor_20260301", "name": "advisor", "model": "claude-opus-5-6"},
    {
        "name": "run_bash",
        "description": "Run a bash command",
        "input_schema": {
            "type": "object",
            "properties": {"command": {"type": "string"}},
        },
    },
]
```

The second entry is the advisor tool (beta header `advisor-tool-2026-03-01`), which here makes Claude Opus 5.6 the model that the request's executor consults.